A request that says nothing about thinking or effort still gets adaptive thinking at effort `medium` when it goes to Claude Haiku 5.5, because those are the model's defaults. No other thinking mode exists on it. To run without thinking, a developer sends this setting:

```
thinking: {type: "disabled"}
```

Claude Haiku 5.5 takes it only while `effort` stays at `high` or lower, even though the full `effort` range extends from `low` up to `max`.